Fatima, a database administrator at a property management company, is handed a Python agent that saves tenant chats to Postgres. It borrows the web app's connection pool, its table keeps growing, and a test comparing saved JSON text with the original fails.

The agent uses the Postgres reference adapter for `SessionStore` from the Claude Agent SDK for Python, which is reference code needing production work.

First, she sizes the `asyncpg` pool to at least the expected number of concurrent sessions and stops sharing it with request-handler code that holds connections. Second, she adds a retention job of the form `DELETE WHERE mtime < ...`, because the table grows unbounded. Third, the failing test is explained by `jsonb`, which reorders keys. The reordering is safe under the `SessionStore` contract, but entries should not be byte-compared.